Suppose a developer in a Claude Desktop third-party (3P) organization sets a value in a personal Claude Code settings file, and the administrator has set it differently for the organization. After the developer signs in to the organization, the administrator's value wins, because personal files have the lowest priority of three levels. The highest level belongs to Claude Code managed settings deployed on the computer itself, such as `managed-settings.json`. The level between those two, delivered at sign-in to the terminal and VS Code, is the Enterprise Admin Console settings.